**What substance does an earnings update need before it passes the earnings-analysis skill's content check? I've seen notes that just say results were good.**

A note like that would fail. The content checks in the quality checklist of the earnings-analysis skill (anthropics/financial-services, from Anthropic) ask for the beat or miss to be clearly stated and quantified, and for key drivers to be explained, not just labeled "strong performance". Updated estimates must appear with old vs. new shown. The price target has to be either updated or explicitly maintained, and the rating confirmed or changed with a rationale. Guidance is analyzed if the company provided it, and the impact on the investment thesis must be assessed.